Check P8, flexible grouping, is confirmed in the teacher plan produced by Anthropic's `k12-lesson-differentiation` skill from the k12-teacher-skills repository. It requires the plan's `Flexible Grouping` section to state the evidence or basis used to assign students to each tier. Examples are a specific prior exit ticket, a diagnostic score, or the statement "Default profile applied — no diagnostic data available". A blank or generic statement fails. The section must also state explicitly that tier assignments are revisable based on formative evidence from this lesson and are not a standing ability track.